Two design drafts reached the lead developer of a sheet music retailer, both for letting Claude search the arrangements database. Their first pages read alike: make a signing authority, then ask an account owner to add it. She wants to know where they part ways.

The drafts describe two certificate options for MCP tunnels in Claude Enterprise. In both, you create the certificate authority (CA) and an Owner or Primary Owner adds it in claude.ai. Two things differ:

| | Your own CA | Your own server certificate |
| --- | --- | --- |
| CA key location | In the deployment | In your own certificate system |
| Server certificate issued and renewed by | The setup component | You |

The setup component is part of the tunnel stack, the deployed software, and the server certificate is for that stack's proxy. The first draft delegates issuing and renewal, while the second keeps the CA key out of the deployment.